**Q: Did Claude Code ever add a way to bring over the MCP servers I had already set up in Claude Desktop, instead of entering them again?**

Claude Code 0.2.36 added a command for that. It imported MCP servers from Claude Desktop:

```bash
claude mcp add-from-claude-desktop
```

A second command in the same release added MCP servers as JSON strings:

```bash
claude mcp add-json <n> <json>
```

These two followed the interactive MCP setup wizard of version 0.2.32, in which running "claude mcp add" added MCP servers with a step-by-step interface.